**Q: On call tonight, and a federated workload started getting denied by the Claude API. Is there somewhere in the Console that says why?**

Yes: the authentication history page in the Claude Console, at `https://platform.claude.com/keys/workload-identity?tab=history`. When a Workload Identity Federation (WIF) exchange fails with the `401` `authentication_error` response and the message `Authentication failed`, that response is opaque, so it won't tell you the cause. The deny reason is shown on the history page instead. If the workload federates through Okta, also check the registered `issuer_url`, since a mismatch there is the most common Okta-side cause; it must include the `/oauth2/<auth-server-id>` path.